Wen writes data pipelines for a diagnostics lab and wants Claude's coding help on his own machine, sometimes at the command line and sometimes in the desktop app. The lab's Claude Enterprise organization has enabled HIPAA and accepted Anthropic's Business Associate Agreement (BAA), and he signs in with his work account.

Two surfaces fit: Claude Code in the terminal via Claude Enterprise sign-in, and Claude Code in the Code tab of Claude Desktop. Each becomes eligible under the BAA by either of two routes. The Primary Owner can apply the HIPAA configuration, a step separate from enabling HIPAA, or the organization can have zero data retention (ZDR) enabled, which is for qualified accounts. With neither, Claude Code is not covered. Under ZDR, Claude Code can't use Covered Models, which require 30-day data retention, unless Anthropic has expressly authorized it. Wen should ask which route the lab uses.